`str_replace` requests from the Claude API text editor tool contain three values for the application to extract: the file path (`path`), the old text (`old_str`) and the new text (`new_str`). The application performs the replacement in that file and returns the result to Claude. The old text must match exactly, including whitespace and indentation.

```json
{
  "type": "tool_use",
  "id": "toolu_01A09q90qw90lq917835lq9",
  "name": "str_replace_based_edit_tool",
  "input": {
    "command": "str_replace",
    "path": "primes.py",
    "old_str": "for num in range(2, limit + 1)",
    "new_str": "for num in range(2, limit + 1):"
  }
}
```